While writing typed models for a travel-booking backend, Kwame reaches the call that fetches an agent's memory container from Amazon Bedrock. So far he has passed the result around as an untyped dictionary, and he wants to name his model after what the call really sends back.

The beta Claude Managed Agents endpoint Retrieve a Memory Store, `GET /anthropic/v1/memory_stores/{memory_store_id}`, returns a `BetaManagedAgentsBedrockMemoryStore` object on Amazon Bedrock. That object represents a `memory_store`, meaning a named container for agent memories. In the documented example response, the object identifies itself this way:

```json
{
  "id": "memstore_01Wf3kQ8tZxB2mVr7HcJ4aNd",
  "name": "User Preferences",
  "type": "memory_store"
}
```

The snippet shows three of the example's fields. Kwame names his model `BetaManagedAgentsBedrockMemoryStore` so that it matches the documented return type.